Image labels give each picture in a Claude API conversation a name. A short `text` block reading `Image 1:` or `Image 2:` sits just before its `image` block, and both the prompt and follow-up turns can then cite that name. New images join through later `user` turns in the same pattern. Claude has access to every image from earlier turns, so the new turn's content need not include them again. A follow-up turn in Python, with base64-encoded PNG data in `image3_data`:

```python
{
    "role": "user",
    "content": [
        {"type": "text", "text": "Image 3:"},
        {
            "type": "image",
            "source": {"type": "base64", "media_type": "image/png", "data": image3_data},
        },
        {"type": "text", "text": "Is this closer to Image 1 or Image 2?"},
    ],
}
```